`StopReasonPauseTurn`, a constant in the `anthropic` package of the Claude Go SDK, reports that a server-side tool reached its iteration limit. To resume, a manual loop appends the paused assistant message to the history and sends that history again, with no user message after it.

```go
messages = append(messages, resp.ToParam())
if resp.StopReason == anthropic.StopReasonPauseTurn {
    continue // next pass re-sends messages; limit repeated resumes
}
```

One extra rule applies: after any response has included a container, every later request must carry that container's ID.